**Q: If a Claude API message thread can't be picked up for the next turn, my code gets an exception, correct?**

Don't count on it. A message thread lets calls after a conversation's first send only their new messages, and each such call is a continue. When a continue can't go on, the whole conversation is sent again. An SDK helper may perform that resend, or drop the thread altogether, with no error reaching your code.

The resend has a real cost: it is slower than having used no thread at all. Exception handlers and error logs may therefore show nothing while those turns take longer. Request bytes reveal it, since a large request after a conversation's first call means the full history went out again.